The `/v1/organizations/usage_report/messages` endpoint of the legacy Usage and Cost API on Claude Platform supports seven dimensions: API key, workspace, model, service tier, context window, data residency and speed. Each one works in two ways. A request can filter the report by the dimension, or it can group the results by it. The endpoint is supported for Claude Console organizations.